**Connector URL versus internal URL on a Claude Enterprise MCP tunnel**

The connector URL is the address entered in claude.ai for a tunneled MCP server's custom connector. It is assembled from three parts: the route name, the tunnel domain displayed on the tunnel's page, and the server's path.

```text
https://docs.abc123.tunnel.anthropic.com/mcp
```

Here `docs` is the route name, `abc123.tunnel.anthropic.com` is the tunnel domain, and `/mcp` is the path. The route's internal URL is a separate value with a stricter form, `scheme://host:port`, and it carries no path at all.